**Fable vs. Opus for our Claude Enterprise users: who should get which?**

Claude Fable is Anthropic's most advanced generally available model, with Very High token intensity, meaning it draws most heavily on your consumption. It's meant for the hardest, open-ended, highest-value work: deep research, complex analysis, and long-running agentic work. Claude Opus sits one step down at High token intensity and handles complex reasoning, research, writing, analysis, coding, and multi-step tasks. Opus is a strong default for most roles and for complex, multi-step work. One workable arrangement is to default the organization to Opus and give Fable to the roles doing the hardest work.